One minute and six years are the two time figures that bound organization activity data in Anthropic's Compliance API. The shorter figure is how soon an activity can be queried after it occurs, and the longer one is how long it is retained. Both describe the Activity Feed. The one-minute figure has exceptions, because Security posture activities can be slower to arrive and some `ccr_session_deleted` activities are slower.